An engineer deploying a Claude Enterprise MCP tunnel might reach for the organization's existing certificate authority (CA) to save a step. Doing so would expose that CA's key: on Kubernetes, to whoever can read Secrets in the install's namespace, and with Docker Compose, to whoever can read `data/`. The correct move is to open a new, empty directory and generate a CA that serves just this one tunnel, leaving the company CA outside the deployment. That rule is part of the certificate option named "Your own CA".